A museum's only developer connects Claude to the collection catalog with containers on two machines. The automatic certificate renewal didn't happen, and she is logged in to the machine she added second, looking for a way to renew by hand.

She needs to switch machines. With a Claude Enterprise MCP tunnel on Docker Compose, renewal of a server certificate issued by the setup component runs on the first host, never on an added host. In the first host's deployment directory, she runs:

```bash
docker compose run --rm -T setup renew-cert --output=dir:/data --renew-before=720h
```

If the last setup run failed, she runs setup again before this command. Afterward, she copies the new certificate to the added host. The command doesn't apply when an organization issues the certificate itself, and a research preview tunnel follows these steps only on release 3.0.0 or later.